**Q: I assumed every breakout in the agent-sdk-workshop ships as a working agent. I opened `config.py` in Freeform and it's all comments. Is my checkout broken?**

Your checkout is fine, but the assumption holds only for the other breakouts. In Anthropic's agent-sdk-workshop repository, those exercises give you a pre-configured starting point: the tools are selected, the prompt is written and mock data is supplied. Freeform ("Build Your Own") deliberately has nothing pre-selected. Its `config.py` consists of commented-out stubs and an empty system prompt, which is exactly what you are seeing. To get going, uncomment one tool category in that file, write a short system prompt, and run the breakout from the repo root:

```bash
./workshop breakout freeform
```